A self-hosted environment for Claude Code cloud sessions has an additional source of managed settings, the settings an organization deploys for security policy and compliance: it also reads the managed settings file in its runner image. Whether that file applies in a given case is decided by Claude Code's rules for combining managed sources. A `managed-settings.json` file on a user's own device, by contrast, doesn't reach a cloud session.